**What happens after an Airtree board meeting ends? Does Claude Cowork handle the write-up?**

Airtree, a venture capital firm, uses its Board Summary Skill in Claude Cowork for that; Skills are what its staff build to automate routine tasks. According to Partner Jackie Vullinghs, it cross-references the notes captured during the board meeting with the prep documents to identify which items were covered and which are outstanding. It has two key outputs: a Slack summary and a detailed meeting record. When the user says "Send," a summary of roughly 250 words goes to a Slack channel. The meeting record acts like an analyst agent: it updates the board prep with everything learned and saves it to the relevant Google Drive folder.